Forty-eight hours is the window for responding to an alert from Anthropic, and 7 days is the window for reporting back. Multi-factor authentication must be phishing-resistant. Traffic is separated by workspaces within 2 weeks under **Internal use**, or by user profiles ahead of serving customers under **Customer use**. These are program requirements for Enterprise Frontier Safeguards (beta, Claude Platform), and the Verification Portal can request confirmation of them before the terms are accepted.